`schedule.cron.upcoming_runs_at` is a read-only list of strings in the `anthropic_beta_deployment` data source of the Anthropic Terraform provider. It holds up to 5 timestamps of upcoming cron occurrences. The list is non-empty for active deployments and for paused ones, where it reflects what the schedule would do if the deployment were unpaused. Once the deployment is archived, meaning `archived_at` is set, the list is empty.